A developer at a restaurant point-of-sale company has been asking a customer to copy role identifiers by hand, one by one, after the customer set up its own Amazon S3 bucket. The Terraform setup file for Enterprise Frontier Safeguards (EFS) on Claude Platform already exposes them as outputs, eleven in all.

Four describe the setup: `BucketName` is the bucket, `BucketRegion` is the region of the bucket and key, `KeyArn` is the KMS key that encrypts the bucket, and `TemplateVersion` is the version of the file. Seven give role ARNs: `IngestRoleArn`, `ReadRoleArn`, `MaintenanceRoleArn`, `MediaErasureRoleArn`, `VerifyRoleArn`, `TranscriptsRoleArn` and `ReviewRoleArn`.

The customer can read those values from the outputs. The published copy of the Terraform file is for review only; the customer runs only the file obtained through the **Connect storage** dialog box.